**Does the Verification Portal take any cloud resource ID, or only certain kinds?**

Only three kinds. The Verification Portal, where organizations request Anthropic's programs, links an AWS account, a Google Cloud project, or an Azure subscription. Once you've proved that you administer it, it becomes a linked cloud account, and each kind reaches a fixed set of platforms:

- AWS account: Amazon Bedrock and Claude Platform on AWS
- Google Cloud project: Claude Models on Google Cloud, both Anthropic managed and Google managed
- Azure subscription: Claude in Microsoft Foundry

Linking doesn't approve you for anything, because each program still needs its own approval. Programs that you already hold can apply once the link exists, so link only the accounts that should have them. A link also can't make a program work on a platform that doesn't offer it.